Two bug reports reach the maker of a poetry-workshop app on Claude Opus 4.5. One admin set the reasoning allowance to 500 tokens. Another set the allowance and the reply cap both to 4,000. Each got a 400 error from the Claude API.

Both values fall outside the range for `budget_tokens` in extended thinking (thinking type `"enabled"`, deprecated). The minimum is 1,024 tokens. Without interleaving, the budget must be less than `max_tokens`, so an equal value fails just as a larger one does.

The admin form should therefore accept 1,024 and up, and stop below `max_tokens`. The ceiling moves only with interleaving, which means thinking between tool calls through the `interleaved-thinking-2025-05-14` beta. Then the maximum is the model's context window, and anything larger returns a 400 error.